Documentation that references changed APIs can be caught by a weekly scan of merged pull requests, which flags the affected docs and opens update PRs. New issues can be triaged every night, labeled and assigned, with a summary posted to Slack. Anthropic calls these patterns docs drift and backlog management, and on April 14, 2026 reported both as common among early users of scheduled routines in Claude Code.